**A separate credential for each customer**

A separate credential for each customer is an option in Linked billing, the Claude Platform OAuth feature (beta) in which customers link their organizations to a developer's app and the app can bill them. The option limits a credential to one customer. It is meant for two kinds of deployment, single-tenant products and sandboxes.